**Which tools in the General Translation connector for Claude deal with files and jobs? Exact names, please.**

The file and job tools in the General Translation connector include these five:

- `create_file_uploads`
- `create_asset_uploads`
- `get_file_content`
- `get_file_status`
- `get_job`

They sit alongside the connector's file workflow, in which Claude uploads source files, queues translations into a project's locales, checks progress, and downloads or reviews the translated files. General Translation is an AI localization platform for software teams, and in its connector the tools that change files ask for confirmation before they run.